**bigquery, redshift and snowflake plugins**

The bigquery, redshift and snowflake plugins in anthropics/claude-tag-plugins connect @claude (Claude Tag) to data warehouses. With bigquery, the agent can run SQL, list datasets and tables, fetch schemas and manage jobs. With redshift, it can run SQL, poll results, and list schemas and tables. The snowflake plugin covers running SQL statements, polling and fetching results, and warehouses.